# Quarterly access review template: IP allowlist credentials

Use these prompts to review who can replace an organization's IP allowlist through the Claude Admin API (beta, `anthropic-beta: admin-ip-allowlist-2026-10-22`). Such a credential can widen the list to every IPv4 address, or block all covered systems except its own. In a Claude Console organization, that includes production API traffic.

**1. Inventory**
- Is every key in a secrets manager?
- Have unused keys been deleted, including Console Admin API keys created before the organization adopted this API?
- In Claude Enterprise, whose keys carry `write:ip_allowlist`? An Enterprise Admin API key with that scope continues to work after its creator changes role or leaves.

**2. Reduction**
- Do Claude Enterprise tools that only read the list hold `read:ip_allowlist`?
- In a Claude Console organization, could an automated job whose platform has an identity provider use a short-lived token (WIF) in place of a stored key?

**3. Detection**
- Is the Compliance API set up? Its Activity Feed records each range that a request adds or removes. A Claude Console organization without it has no record of who changed the list.
- Does an alert fire when the feed reader receives a 403? A write can block that system too.
- If the allowlist is off, who reviews the list before it is turned on? A stolen credential can edit it from any address meanwhile, and those edits apply once someone turns it on.

**4. Recovery**
- While the allowlist is on, what does `enforcement.admin_access.type` show? `listed_addresses_only` limits the settings page to listed addresses. `any_address` permits any address if the page is available to the organization; test it from outside the list.
- Can a write credential still call from a listed address to repair a bad write? If neither route works, contact Anthropic support.